Helga is the only writer at a logistics software startup. This week she owes a sales one-pager, a help article, a press release and the wording for a failed-upload alert, and her drafts all read like the one-pager.

In Anthropic's Marketing plugin, the brand-review skill's tone-by-channel guide gives each format its own tone, the emotional inflection applied to a consistent brand voice. Sales collateral should be confident, benefit-driven and specific. Support or help docs should be clear, patient and step-by-step: "If you see this error, here's how to fix it." A press release should be formal, factual and newsworthy: "The company today announced the launch of..." Error messages should be empathetic, helpful and blame-free: "Something went wrong on our end. We're looking into it."

Helga keeps the benefit-driven language in the one-pager and rewrites the alert so that it blames no one.